Does a request to Claude need a special setting before it can translate German into Korean? It does not. A system prompt that names both languages, such as `Translate the user's message from German to Korean. Respond with only the translation.`, goes into an otherwise ordinary request. The capability at work, handling input and output across languages, is multilingual support, and in the Claude Messages API it is permanently active for all models.